Race organisers want the final summary once an agent has reconciled thousands of marathon timing records. Their developer searched every event log for each helper's answer and for a hand-back message to the agent, and found neither.

Nothing is missing. In Claude Managed Agents (beta), a dynamic workflow run keeps these outcomes off the event streams. No event records the result that one of the run's threads gave the workflow. After `workflow_run.status_ended`, the server sends the agent an ending notice, and that notice isn't an event on any stream either. Code that waits for an `agent.thread_message_received` from the run is waiting for the wrong thing.

The agent takes a turn on the notice, and that turn's events are visible, so the app watches for `workflow_run.status_ended` and reads what follows. A run ended by the session being archived or terminated gets no notice and no turn.